**Q: What exactly should my async generator yield when I stream input to `ClaudeSDKClient.query()` in Python? Just `{"role": "user", "content": ...}`?**

Not quite: that part needs a wrapper. In the Python Agent SDK (`claude-agent-sdk`), a streamed user message dict has two top-level keys. `"type"` is set to `"user"`, and `"message"` holds an inner dict with `"role": "user"` and the `"content"`. The full shape is `{"type": "user", "message": {"role": "user", "content": "..."}}`.

```python
async def message_stream():
    yield {
        "type": "user",
        "message": {
            "role": "user",
            "content": "Describe any patterns you see: Temperature: 25°C, Humidity: 60%",
        },
    }
```

With a connected `ClaudeSDKClient` named `client`, send it using `await client.query(message_stream())` and read the reply from `client.receive_response()`. Keep all the material Claude should read before answering in a single dict, since Claude Code responds to the first yielded message without waiting for later ones.